**Stopping the use of a plugin that a colleague built and shared**

Suppose a member of a Claude Enterprise organization made a plugin, shared it, and perhaps has since left. The Plugins API cannot pause it or hide it. The one option is permanent removal, and that is open only if the plugin sits in a `manual` marketplace. Removal withdraws every share and takes the plugin from its owner too; an organization-owned plugin would instead lose its installation settings. The request to send is `DELETE /v1/organizations/plugins/{plugin_id}`, and the owner's departure does not block it.